Claude Opus 4.8's default design style, built on warm cream backgrounds, serif display type, and a terracotta or amber accent, suits some briefs and not others. It reads well for editorial, hospitality, and portfolio work. It is a poor fit for dashboards, dev tools, fintech, healthcare, or enterprise apps.